**Renaming or relabeling a Managed Agents vault**

Two things about a vault can be changed through the Claude API's update route: its name and its metadata. A vault, in the Managed Agents beta, holds credentials that agents use during sessions. A new name goes in the `display_name` body parameter, and metadata changes go in `metadata`. Neither field is required, so a rename can be sent alone to Update a Vault (`POST /v1/vaults/{vault_id}`):

```json
{"display_name": "Example vault"}
```